Three departments at a science museum shop share one long-lived agent session, and a Go developer must report how many tokens each department's bulk job consumed.

Each job is a workflow run in Claude Managed Agents: an execution of a program the agent wrote to run many agents in session threads (dynamic workflows, beta). A run's usage is computed from the thread list:

1. List the session's threads, passing each response's `next_page` as `page` until it is `null` or missing. In the Go SDK these are `NextPage` and `Page`, and the end value is `""`.
2. Keep threads with the run's `workflow_run_id` (`WorkflowRunID` in Go).
3. Skip any thread with no `usage` (`Usage` in Go).
4. Add up the token counts in `usage`.

Finished jobs work too, because the list includes archived threads, whose status is `terminated`.